`HeaderMismatch` is the JSON-RPC error with code `-32020` in the Model Context Protocol (MCP) Streamable HTTP transport, revision 2026-07-28. It signals that the HTTP headers do not match the corresponding request body values, or that required headers are missing or malformed. A server that rejects a request because header validation failed MUST return HTTP status `400 Bad Request` and MUST include a JSON-RPC error response carrying this code. The number `-32020` is allocated from the sub-range that the MCP specification reserves for protocol-defined errors.